Pause Deployment and Unpause Deployment are a matching pair of operations in the beta Deployments API of the Claude API. Both are POST requests aimed at one deployment, identified by `{deployment_id}`. The first ends in `/pause` and pauses the deployment, while the second ends in `/unpause` and unpauses it.

```http
POST /v1/deployments/{deployment_id}/pause
POST /v1/deployments/{deployment_id}/unpause
```